A study coordinator is about to try an automated protocol-writing tool for the first time. She wonders whether it will start producing documents the moment she opens it, before she has gathered her notes.

The clinical-trial-protocol-skill in Anthropic's anthropics/healthcare repository is written to wait for her. Its orchestrator, the main instruction file that directs the steps, follows what it calls a "SIMPLE START" approach. It tells Claude to do three things in order. First, display the welcome message. Second, ask the user to confirm (yes/no) that they are ready to proceed, and wait for that confirmation. Third, go directly into the Full Workflow Logic and run the subskills sequentially, where a subskill is the separate instruction file for one step.

Under these instructions, the coordinator sees the welcome message and a question first, and the steps begin after she confirms.